**A file created ten minutes before midnight UTC**

At 23:50 UTC, Claude successfully creates a file in a chat where it has run no Bash command and has created or edited no file that day. A session begins at that moment and ends ten minutes later, with the UTC day. A successful Bash command or file edit would have opened it in the same way. This is the session definition that the Claude Enterprise Analytics API began rolling out gradually on November 20, 2026, for Chat and Cowork unified.